**How many CAs can one tunnel have registered?**

*Short version: new CA coming, old one still in use. Which call, and is there a cap?*

Two active CA certificates at a time is the limit for an MCP tunnel on Claude Platform (research preview). That second slot is what allows zero-downtime rotation, since the old and new CA can be active side by side. Upload a CA certificate with:

```http
POST /v1/tunnels/{tunnel_id}/certificates
Authorization: Bearer <token>
anthropic-version: 2026-10-21
anthropic-beta: mcp-tunnels-2026-06-22
```

The token comes from Workload Identity Federation and needs the `workspace:manage_tunnels` scope. Keep in mind that the server certificate presented by the tunnel proxy must be signed directly by a registered CA.